An Enterprise Admin API key that has the `write:members` scope outlasts its creator's position in a Claude Enterprise organization. If that person changes role, the key keeps working, and the same is true if they leave the organization. It therefore remains valid for the Admin API's beta member sign-out, `POST /v1/organizations/users/{user_id}/sign_out`, until someone deletes it.